**The `claude-pr-steward-watching` label when shutting PR Steward down**

The `claude-pr-steward-watching` label is on the pull requests that PR Steward continues to work on for a time after being turned off. To stop it there too, remove the label first from the pull requests that your change covers, and then turn off PR Steward on the **Claude Ship** page. If you already turned it off, removing the labels afterward stops it, unless your GitHub organization is linked to more than one Claude organization.